**Giving Claude in Slack a repository's missing tools and conventions**

Claude Tag works inside a sandbox that ships with standard tools, which may not include the database client or language runtime your repository depends on. To close that gap, and to teach repo-specific habits like PR labels and file layout, write them down where every session touching the repo will find them, whichever Slack channel started it. That place is `CLAUDE.md` at the repo root, editable by anyone with repo write access. Claude executes the install commands listed there when a task calls for them.